A request in a Claude message batch can end in four ways: `succeeded`, `errored`, `canceled` or `expired`. Expired ones call for resubmission, so it helps to gather their `custom_id` labels. The Message Batches API reports each outcome in `result.result.type`, which this TypeScript SDK loop checks for the batch `messageBatch` created earlier.

```typescript
const toResubmit = [];
for await (const result of await client.messages.batches.results(
  messageBatch.id,
)) {
  if (result.result.type === "expired") toResubmit.push(result.custom_id);
}
```